Whether Claude may approve GitHub pull requests is the first decision when planning a policy file for Claude Approvals, the file that says whose approval a pull request needs. A team content to let the author usually be enough once Claude's review passes copies the starter policy "Let Claude approve when Code Review passes". A team that usually wants another person besides the author, with Claude limited to comments, copies "Keep two people on each change".